"List an account's meeting or webinar summaries" is a Zoom API endpoint in the Summaries table of the granular OAuth scopes reference, a file of the partner-built Zoom plugin in anthropics/knowledge-work-plugins. That table assigns it two scopes, `meeting:read:list_summaries:admin` and `meeting:read:list_summaries:master`. No form without a suffix is listed for it, which sets it apart from the get and delete summary endpoints in the same table.